**Hi! I'm making a virtual camera overlay as a Zoom App, and my first draw calls fail when I make them right at startup. What could be going on?**

You may be hitting a race condition that the zoom-apps-sdk skill in the partner-built Zoom plugin for Claude describes for camera mode, the Layers API mode used for virtual camera overlays. Camera mode uses CEF, and CEF takes time to initialize. If your app calls `drawImage` or `drawWebView` too early, before that initialization is done, the call may fail.

The skill's fix is to implement retry with exponential backoff: when a draw call fails, wait and try again, lengthening the wait after each failed attempt. That gives CEF time to finish starting up before `drawImage` or `drawWebView` is called again.